A sandbox pod can be refused its CMA work item because of when it was built. If it was created before its Sandbox's fetch container was switched to a newly written nonce Secret, the nonce it offers is unknown to the dispatcher. This arises on the direct path (`-claim-mode` `direct`), where a per-sandbox nonce identifies the pod and a dispatcher restart forces a new Secret to be issued for a kept Sandbox. `cma-dispatcher`, in anthropics/anthropic-cli, does this when it re-arms the Sandbox.